**Accounting for the price of optimization**

Two kinds of spending arise when a configuration is searched automatically: the evaluation runs, and the tokens consumed by the search itself. Anthropic's figures for tau2-bench retail come from the Claude API skill's `hillclimb` command. For the first search, $228 USD of search tokens came on top of $179 USD of evaluation. About 19 evaluation runs and $120 USD went into the second search, which began on Claude Sonnet 5 and ended with no change kept.